A graduate student has a research agent working on her laptop. She wants to know whether moving it to a hosted service, and perhaps later to a cluster, means rebuilding it each time.

Anthropic's claude-cookbooks repository answers this in its `claude_agent_sdk/hosting/` directory. That directory takes the research agent from the notebook `00_The_one_liner_research_agent.ipynb` and deploys it through three tiers: local Docker, Modal and Kubernetes. Modal is Tier 2. The agent, the container image and the HTTP interface are the same across all three tiers. Only the operational machinery around the container changes.

She can therefore keep the same agent and keep sending prompts to the same endpoint, `POST /sessions/{session_id}/messages`, at every tier. The notebook `07_Hosting_the_agent.ipynb` walks through the full narrative.